A team onboarding pipeline that should also hand Claude the team's GitHub repositories for use in Slack is a case for automation. So is a version-controlled file that records which repositories Claude may use from Slack, or a repository that Claude should read and not write to. A single edit needs no code, because the Claude Tag Bundle can be edited in claude.ai. For the other cases, use the Bundle repositories operations of the Claude Tag API, a beta open to Claude Enterprise organizations only.